**A refused apply leaves stale telemetry credentials behind**

An OpenTelemetry destination can go on using its old credentials after a Terraform apply that was meant to swap them. With the Anthropic Terraform provider on the Claude API, this happens when the API refuses an organization-scoped personal or service account key during the apply. Exports then stop as soon as the observability platform revokes the old credentials. That kind of key handles workspaces if its owner has the admin organization role, but destination, external key and workspace member changes should run under a credential that carries `org:admin`.